The `## Plant context` block is the plant profile in the Claude for Manufacturing plugin, normally kept on the private `Plant setup: <company>` page and read at `profile_path`. When there is no page and no file at `profile_path`, a skill falls back to an older profile: the same block in `CLAUDE.local.md` under Claude Code, or in the project's memory under Cowork. A separate case arises when the artifact tools are missing or a call to them is refused. The skill then uses the files as printed and says nothing about a page.